**The built-in maintenance prompt of `/loop` in Claude Code**

The built-in maintenance prompt is what Claude runs when `/loop`, Claude Code's bundled skill for repeating a prompt, gets no prompt and no `loop.md` replaces the default. Each iteration first continues unfinished work from the conversation, then tends the current branch's pull request (review comments, failed CI runs, merge conflicts), and runs cleanup passes such as bug hunts or simplification when nothing else is pending. Pushes and deletions go through the session's permission checks. On Amazon Bedrock, Claude Platform on AWS, Google Cloud's Agent Platform and Microsoft Foundry, or with feature-flag fetching off, it requires Claude Code v2.1.248 or later.